**Worked example: one approval gate across four Claude SDK tool runners**

A team runs a `send_email` tool in four services written in PHP, Ruby, C# and Go. Each service uses its Anthropic SDK's tool runner, the beta helper that executes tools and returns results to Claude. The team wants an operator to be able to refuse a send. A manual loop is the recommended design for approvals, but suppose the team keeps the runner.

Two mechanisms are available. One is a take-over, where loop code supplies the assistant message and the tool results itself. The other is a gate inside the tool that returns a "user declined" result.

**PHP** can take over:

```php
$runner->pushMessages(['role' => 'assistant', 'content' => $message->content], ['role' => 'user', 'content' => $toolResults]);
```

`$toolResults` must contain a `tool_result` for each call in the message for the function to be stopped. With only the assistant turn pushed, the email goes out.

**Ruby** can as well, from within `each_message`:

```ruby
runner.feed_messages({ role: "assistant", content: message.content }, { role: "user", content: tool_results })
```

The function is stopped, but these turns fall outside `max_iterations`, so the service keeps its own tally.

**C#** cannot rely on `runner.PushMessages(...)`, because the function runs afterward anyway. The check goes in the tool's `Run` method, which returns "user declined" on refusal.

**Go** offers no take-over at all. `AppendMessages` doesn't provide one, so the check lives in the tool's handler.

Since the in-tool gate works in every SDK with a runner, the team could also adopt it in all four services and share one design.